**`example_data/` in the Claude Managed Agents cookbooks**

`example_data/` is the folder that holds all fixture data for the Claude Managed Agents cookbooks in the `managed_agents` directory of anthropics/claude-cookbooks. It contains two kinds of material. The applied cookbooks draw their input CSVs and supporting assets from it. The guided tutorials read their planted-trap fixtures from it too. A map of the directory is in `example_data/OVERVIEW.md`.